**Q: My repo has `.env` files with API tokens. I assume Claude Code scans everything in the folder, so how do I keep those out?**

It doesn't scan the whole repo. Claude Code reads only the files that it needs for the task at hand. For a hard block on particular files, add a Read deny rule, a permission rule that forbids reading matching files, in `.claude/settings.json`. For `.env` files, the rule looks like this:

```
"Read(.env*)"
```

Make sure that you add it as a deny rule, not an allow rule. Once a file is denied, Claude Code can't read it, even if you accidentally ask it to open that file during a session.